"We already have a second agent look at the result when Claude finishes, so we're covered, right?" asked Tomasz, a tech lead writing his team's working guidelines. He was treating two different things as one.

In Claude Academy's AI-native SDLC playbook, a feedback loop is a check such as tests, a build, or a screenshot diff that Claude uses on its own work. It runs through the whole task, as many times as the work requires.

What Tomasz described is a verifier subagent. That is one way to package the final check: it runs in a fresh context window once the session believes the work is done, so the verdict is not colored by the assumptions that produced the code. His guidelines should list the two separately, with the loop running during the work and the verifier at the end.